To test a React Native Zoom Video SDK app on a surface that resembles production, one custom session screen is the recommended build. An event log panel with timestamps and remote participant video tiles go on it, as do a camera switch and speaker toggle (the device controls), mute-unmute and video on-off (the local controls), and actions to join or leave. The recommendation belongs to the Event Handling Pattern example in the partner-built Zoom plugin for Claude, which calls this screen a practical custom UI baseline.